To see what users really receive when they consume `@anthropic-ai/sdk` under different runtimes, module systems, TypeScript configs, package managers and bundlers, the Anthropic TypeScript SDK repository tests a packed build of the library. A tarball produced by `npm pack` goes into a set of small projects, and each one makes its calls to a mock server that runs locally from `mock-server.mjs`. This suite is called the ecosystem tests, and it lives under `ecosystem-tests/` in anthropics/anthropic-sdk-typescript.